A team lead at a newsroom is onboarding three engineers to a headline-suggestion project that lives in its own Claude Platform workspace. So far she has been creating every credential herself, and she wants to know who can do it without her.

Roles decide this. A personal API key scoped to one workspace (a key that acts as its owner and works only there) can be created by a Workspace Developer, Workspace Limited Developer, or Workspace Admin in that workspace. Organization developers who are members of the workspace can create one too.

A legacy workspace key, which acts as no one, can be created by the same three workspace roles. Organization admins have the Workspace Admin role in every workspace, so they qualify for both kinds everywhere.

Giving each engineer one of those three workspace roles lets them create personal keys in the Claude Console.